Where do the model name, token limit and conversation go when PHP code builds a Claude API Message Batch? They are grouped in a nested array that uses camelCase parameter names, and the Claude PHP SDK expects that array under the key `params`. The identifier chosen for the request is kept outside it, under `customID`.

```php
$entry = [
    'customID' => 'summary-7',
    'params' => [
        'model' => 'claude-opus-5-6',
        'maxTokens' => 1024,
        'messages' => [...],
    ],
];

$batch = $client->messages->batches->create(requests: [$entry]);
```

Every element of the `requests:` array has this same two-key shape.